A platform engineer's assistant app talks to a calendar server and a file server, both protected Model Context Protocol (MCP) servers reached over HTTP. He asks for tokens without saying which server each one is meant for and tracks the pairing in his own lookup table.

The MCP authorization specification (version 2026-07-28) requires the client to state the target explicitly. MCP clients MUST implement Resource Indicators for OAuth 2.0 (RFC 8707), which name the resource a token is requested for. The `resource` parameter has three requirements:

1. It MUST appear in both authorization requests and token requests.
2. It MUST identify the MCP server that the client intends to use the token with.
3. It MUST use that server's canonical URI, its resource identifier under RFC 8707 Section 2.

For a file server at `https://mcp.example.com/mcp`, he sends that URI as `resource` in both requests.